**Q: Full tool list for Geekbot on Claude?**

Geekbot, the standup and poll assistant for Slack and Microsoft Teams, names 17 tools in its Claude marketplace listing. In the listing's alphabetical order, they are:

- `create_out_of_office`
- `create_poll`
- `create_standup`
- `delete_out_of_office`
- `delete_report`
- `edit_out_of_office`
- `edit_report`
- `get_current_user`
- `get_poll_participation`
- `get_poll_results`
- `get_standup_participation`
- `list_out_of_office`
- `list_polls`
- `list_reports`
- `list_standups`
- `list_team_members`
- `post_report`

Seven of these deal with standups and reports, four with polls and four with out-of-office entries, while the remaining two cover the current user and team members. Connecting Geekbot to Claude requires a Geekbot paid plan.